Analysts at a market research firm ask for higher Claude Enterprise allowances near the end of big studies, and their requests wait until an administrator notices them. A developer plans a small approval bot for team leads.

The Spend Limits API provides what the bot needs, given an Enterprise Admin API key with two scopes, which are named permissions on the key. `read:spend_limits` reads the spend limit that applies to each member and reads members' increase requests. The bot uses it to show a lead the request next to the analyst's current limit.

`write:spend_limits` approves or denies increase requests, and it also sets or clears per-user spend limits. The bot can thus act on the lead's decision, or set a limit for an analyst and clear it after the study. The write scope doesn't cover reading, so the key takes both.